**Custom tool calls and `ask` calls as reconnect candidates**

Custom tool calls, together with calls whose `evaluated_permission` is `ask`, make up the set that might still wait on a client reconnecting to a Claude Managed Agents session with async tools (beta). The field's name varies by SDK language:

- Java, PHP: `evaluatedPermission`
- C#, Go: `EvaluatedPermission`

While collecting these calls from the threads' events, keep a single entry per call. The primary thread lists the calls of its subagents too, so one call can turn up in more than one list.